**Reference card: three program identifiers for an EFS platform on Amazon Bedrock**

A company that serves Claude to its own customers through Amazon Bedrock and offers them Enterprise Frontier Safeguards (EFS) works with three similar-looking identifiers in the AWS CLI (2.42.0 or later).

| Identifier | Program | Account setting on a platform |
| --- | --- | --- |
| `anthropic-efs-platform` | EFS platform program | `enabled`, after approval |
| `anthropic-efs` | EFS | `disabled` |
| `anthropic-edc` | Enterprise Data Controls | `disabled` |

**Applying.** This command returns an `applicationToken`:

```bash
aws bedrock start-trusted-access-program-account-application \
  --program-identifier anthropic-efs-platform \
  --region us-east-1
```

Open `https://portal.anthropic.com/partner-login/aws#applicationToken=<application token>` within an hour, and guard the link as a secret.

**Checking approval.** Anthropic reviews the application. A status of `eligible` from this command means it is approved:

```bash
aws bedrock get-trusted-access-program \
  --program-identifier anthropic-efs-platform \
  --region us-east-1
```

**Setting enrollment.** One command covers all three rows. The two opt-outs come first, and they keep the account from inheriting EFS or Enterprise Data Controls if its AWS Organization enrolls. The final call joins the platform program.

```bash
aws bedrock put-trusted-access-program-account-enrollment \
  --program-identifier anthropic-efs --opt-in disabled --region us-east-1

aws bedrock put-trusted-access-program-account-enrollment \
  --program-identifier anthropic-edc --opt-in disabled --region us-east-1

aws bedrock put-trusted-access-program-account-enrollment \
  --program-identifier anthropic-efs-platform --opt-in enabled --region us-east-1
```

**Account warning.** Because the opt-outs apply to the whole account, run this setup only in an account that doesn't use EFS for your own traffic and doesn't have zero data retention. Turning the two programs off could end zero data retention too.